**Telling Claude Tag's access failures apart**

The form of a Claude Tag error in Slack shows which problem occurred. If a connected service's credential has failed, Claude describes a tool error within its reply. If someone sends Claude a direct message and their seat doesn't qualify for DMs, the response is "Your Claude account is connected, but it doesn't have access in this organization". A third case is Claude's own request failing an authentication check mid-turn, which is not a sign of trouble with a connected service. That case produces the notice "I hit an authentication error and couldn't finish this turn."